**Who decides what Claude can reach in Slack**

Before members can tag @Claude in a Slack channel, someone has to pick the channels that Claude may access and decide which tools, data, and codebases it is connected to. Those choices belong to a person holding the Primary Owner or Owner role. Making them is the setup step for Claude Tag, which is in beta for organizations on the Team plan or the Enterprise plan.